**I edited my system prompt mid-conversation and Claude Opus 5.6 rejected the next request. Is that expected?**

Yes. Claude Opus 5.6 has preserved thinking, so a request that sends thinking blocks back gets a prefix check. That check confirms that `system`, `tools`, and earlier messages haven't changed since Claude produced each block. Your edit to `system` made the thinking already in the conversation invalid.

With `prefix_mismatch_behavior` left unset, five models answer a failed check with a 400 error: Claude Fable 5.2, Claude Mythos 5.2, Claude Mythos 5.1, Claude Opus 5.6, and Claude Sonnet 5.6. This holds on the Claude API and the cloud platforms that run the check. Message Batches API items are the exception: with the setting unset, they get no error.